**What a deal team receives from a diligence checklist**

A deal team following diligence week by week needs a regular update and a quick view of progress. A weekly status update format serves the first need, and a summary dashboard of outstanding items, red flags and percent complete per workstream serves the second. The underlying checklist comes, as the default, in an Excel workbook with one tab per workstream. These deliverables are the output step of dd-checklist, a private-equity skill in Anthropic's GitHub repository anthropics/financial-services.